**Handing over an organization when its lead retires**

The division chief who held the top role in a Claude for Government organization is retiring on Friday. Nkechi, a tenant administrator for the agency, needs to give that role to the deputy and take it from the chief.

Tenant administrators gained this ability in release 2026.09.29.1, which let them grant and remove the Primary Owner role in an organization that doesn't manage its own billing account.

Billing is the condition to check first. If the division's organization doesn't manage its own billing account, Nkechi can grant Primary Owner to the deputy and remove it from the chief herself. The release did not extend this ability to organizations that manage their own billing account. To find an organization's Owners quickly, she can use the **Role** filter that release 2026.09.24.1 added to the Users page.